tfcompat, the breaking-change check for the Anthropic Terraform provider, is run in two steps from the root of the anthropics/terraform-provider-anthropic repository. The first command creates a Git worktree at `../base` from `origin/main`, or from whichever branch the change targets. The second starts the tool with `go run`, passing the seeds file through `-seeds`, then the base directory, then the current directory.

```sh
git worktree add ../base origin/main # or the branch your change targets
go run -C tools/tfcompat ./cmd/tfcompat -seeds "$PWD/tools/tfcompat/seeds.json" "$PWD/../base" "$PWD"
```